**Q: My understanding is that once an Anthropic federation issuer is archived, every rule pointing at it stops exchanging tokens. Correct?**

Yes. A federation issuer is an external OIDC identity provider that an Anthropic organization trusts for the RFC 7523 jwt-bearer grant. The Anthropic Terraform provider's `anthropic_federation_issuer` data source exposes a read-only String named `archived_at`, and if it is set, all rules referencing that issuer reject token exchange. The effect covers every such rule.

You can surface the value to check an issuer's state:

```hcl
data "anthropic_federation_issuer" "example" {
  federation_issuer_id = var.federation_issuer_id
}

output "issuer_archived_at" {
  value = data.anthropic_federation_issuer.example.archived_at
}
```